**Q: When I fork a Claude Code session, can I pick the new session's ID myself?**

Yes, starting with Claude Code 2.0.73, which added support for custom session IDs when forking sessions. Three flags work together: `--session-id` supplies the custom ID, `--fork-session` requests the fork, and either `--resume` or `--continue` accompanies them.

With `--continue`, the command takes this form, where `<id>` stands for your custom ID:

```bash
claude --continue --fork-session --session-id <id>
```

The other supported combination uses `--resume` in place of `--continue`, together with the same `--fork-session` and `--session-id` flags.